**Bringing a Claude Code mod back after a failed load**

A load failure can leave a Claude Code session with no running version of a mod at all, not even the earlier one. To recover, correct the error first and then run `/reload-plugins` inside the session. If someone else wrote the mod and you only installed it, the author is the person to ask for the correction. You're in this state when the reason after `hooks module did not load:` finishes with `; the version loaded before is unloaded`.